**Decision guide: long cached conversations with thinking on the Claude API**

An application that combines thinking (the reasoning Claude writes in thinking blocks before it answers) with prompt caching should check one model default early: whether thinking from earlier turns stays in the context.

**Which default does your model have?** Claude Haiku 4.5 keeps only the thinking of the turn in progress. So do Claude Sonnet 4.5, Claude Opus 4.1, Claude Opus 4 and Claude Sonnet 4, on platforms that still serve them. For this group, any user message other than a tool result clears all earlier thinking blocks out of the context. Models such as Claude Haiku 5.5, Claude Sonnet 4.6 and Claude Opus 4.5 keep thinking from all earlier turns.

**What does your traffic look like?** On Claude Haiku 4.5 the type of user message is the trigger. Sending a tool result leaves the current turn's thinking where it is, so a tool loop continues without a strip. An ordinary user message removes the earlier blocks and brings a cache miss with it.

**How far back does the miss reach?** It starts at the earliest stripped block. The most recent block is not the boundary, so thinking near the top of the messages puts almost everything after it out of reach of the cache. Tools and the system prompt stay cached.

**Can breakpoints help?** A cache breakpoint that sits after a thinking block, whether on a `tool_result` or on the new user text, does not avoid the miss on Claude Haiku 4.5.

**Options.** Choose a model that keeps earlier thinking, or change the default with thinking block clearing, which works in either direction. Keeping blocks allows cache hits across a conversation, but it uses more of the context window, and kept blocks are billed as input. Stripped blocks use no context and aren't billed.